Elena manages the catalog for a garden supply wholesaler and needs supplier data pulled from the web. Her worry is that an automated tool will pick the wrong fields without asking her, and that nobody will check the finished crawler.

The Zyte Web Data plugin for Claude Code, by its listing's account, involves the user early and tests at the end. It builds a typed extraction schema, the list of fields to collect and their types, through an interactive approval loop, so Elena approves the schema as it takes shape. It then generates page objects, which hold the extraction code, and navigation spiders, which move through the site; the listing calls these maintainable. Finally it validates everything with automated test crawls. Running `/scrape` with a URL and a description starts this process.